**Role updates in the Claude Enterprise Admin API: accepted values**

A role update changes the organization role of an existing member, and it can set only `user` or `managed`. Invite creation is held to the same pair of values. Neither request can produce an owner or a membership admin, because administrative roles are assigned in claude.ai organization settings. The restriction also runs the other way: once a member holds an administrative role, the Admin API can neither modify that member nor remove them from the Claude Enterprise organization.